Where do the HIPAA and zero data retention statuses of fine-grained tool streaming apply? This Claude Platform feature, which delivers a tool's input while it is being generated, is Eligible for HIPAA. It is Eligible for zero data retention too, subject to restrictions on Covered Models. Both statuses are stated for exactly one listed endpoint, and that endpoint is `/v1/messages`.